Suppose you uploaded a custom skill to Claude and it doesn't seem to activate. Check first that it is enabled in your skills list. Then send a variety of prompts that ought to trigger it and read Claude's thinking, which shows whether Claude is loading the skill. When the skill stays unused on prompts where it should apply, the thing to revise and retest is the skill's description field in skill.md, the skill's core file.